**Sources of `TUNNEL_DOMAIN` and `TUNNEL_TOKEN` by install path**

`TUNNEL_TOKEN` and `TUNNEL_DOMAIN` hold an MCP tunnel's token and domain in the Docker Compose install for Claude Platform (research preview), and their origin depends on the path. With programmatic access, both are read from files:

```bash
export TUNNEL_DOMAIN=$(sudo cat data/tunnel-domain)
export TUNNEL_TOKEN=$(sudo cat data/tunnel-token)
```

In the manual flow, both are copied from the tunnel detail page in the Claude Console. The **Domain** there has the form `abcd1234.tunnel.anthropic.com`, and the eye icon next to **Token** fetches a string beginning `eyJ...`.